**We run Claude on Google Cloud's Agent Platform, and I want to swap the storage bucket for just one region. I'm assuming the update call overwrites the whole configuration, so I have to resend every region or lose it. Is that right?**

No, you don't need to resend them. In the Claude API's beta organization Providers group, the endpoint is Update Google-Managed Project Data Controls:

```
POST /v1/organizations/providers/google/projects/{project_number}/data_controls
```

Any controls and regions that you leave out of the request stay as they are, so a request covering only the region you care about leaves the others untouched. With this endpoint you can change the encryption key or the bucket set for a region, or turn a control on or off. `{project_number}` is the number of your Google Cloud project.